Tapan Chugh of the University of Washington and Sam Morrow of GitHub share the facilitator role, Cliff Hall of Futurescale is the maintainer, and Kurtis Van Gent of Google is the core maintainer. These four people, all listed with an initial term, make up the leadership of the Progressive Disclosure Working Group within the Model Context Protocol (MCP) community.